**This Python works, but I never specified a beta anywhere. Did I get lucky, or is it meant to work like that?**

```python
dream = client.beta.dreams.create(
    inputs=[
        {"type": "memory_store", "memory_store_id": store_id},
        {"type": "sessions", "session_ids": [session_a, session_b]},
    ],
    model="claude-sonnet-5-6",
)
```

That's by design. For Claude Managed Agents, the SDK sets the right beta header on each call, so choosing one isn't your job. The call above creates a dream, the research preview job that rebuilds a memory store from past sessions, and dream endpoints require `dreaming-2026-04-21`. A later `client.beta.sessions.create(...)` is a session call, which uses `managed-agents-2026-04-01`, while memory store calls use `agent-memory-2026-07-22`. The Python SDK handles the selection in all three cases.